# Troubleshooting: Claude's Instructions Apply in the Wrong Places

## Instructions from one project have no effect in other chats

**Cause:** Project instructions describe the context and requirements of a single project in Claude, and they apply only to chats within that project. A chat outside the project is not covered by them.

**Fix:** Decide how far the guidance should reach. Anything meant to affect all of your interactions belongs in Instructions for Claude, the account-wide setting also called profile instructions. Guidance or context for one particular project stays in that project's instructions. If your aim is to customize how Claude formats and delivers responses, use a skill.

## Text written for Claude Cowork appears in the account-wide setting

**Cause:** For people who used Global instructions in Claude Cowork, those instructions are part of Instructions for Claude once they have the new Claude experience.

**Fix:** Check the Instructions for Claude setting and make sure the text there is what you want.

## The setting is not where you expect it

**Cause:** The labels depend on which Settings layout you have.

**Fix:** Both routes begin the same way: click your initials in the lower left corner and select "Settings." From there, choose "Your Claude" and look under "Instructions." In the older Settings layout, choose "Account" and look under "Instructions for Claude."